# Switching EFS on and off for a Bedrock project

One AWS CLI command controls both ends of an end customer's time in Enterprise Frontier Safeguards (EFS) on Amazon Bedrock. The platform, which is the company serving Claude to that customer, enrolls the customer's dedicated Bedrock project like this:

```bash
aws bedrock put-trusted-access-program-project-enrollment \
  --program-identifier anthropic-efs \
  --project-identifier "$PROJECT_ID" \
  --opt-in enabled \
  --region us-east-1
```

While EFS is on, each request must reach the `bedrock-runtime` endpoint in the project's Region and carry two identifiers: the project and its linked user profile, the record that identifies the customer to Anthropic. Leaving out the profile or sending another one returns a 400 error. Leaving out the project may raise nothing, because such a request can be served without EFS.

When the customer leaves EFS or loses approval, the platform proceeds in a set order. First it sends the customer's requests without a project. Then it runs the enrollment command again with the flag reversed:

```bash
aws bedrock put-trusted-access-program-project-enrollment \
  --program-identifier anthropic-efs \
  --project-identifier "$PROJECT_ID" \
  --opt-in disabled \
  --region us-east-1
```

Any request that still names the project after this can fail with a 400 error. Once EFS is off, Amazon stores and reviews the customer's retained requests.

A customer who needs a different user profile follows another path. The link is fixed: a linked project can't be moved to another profile, so the platform repeats onboarding with a new profile and a new project. Profiles shouldn't change, and where a change is needed, it shouldn't happen more than once in any 30-day period.